**`vault_ids`**

`vault_ids` is the session field that attaches vaults (credential stores) to a Claude Managed Agents session, a beta feature. It can be set when the session is created but not through session update. The SDK docstring for the update case reads "Not yet supported; requests setting this field are rejected".